A managing partner assumes that the software itself blocks any change to her firm's client records until an advisor says yes. The README of Claude for Financial Advisors, Anthropic's plugin of advisor workflows, draws the line differently. Because the plugin's skills and agents are instructions, not code, three of its guardrails are "enforced by the model following them, not by the runtime." The first is advisor approval before any write. The second is that connector-reading subagents, the helper agents that read connected systems, never call a connector's write or send tools. The third is that arithmetic happens in a shell that never sees document text. Other limits are structural: file-parsing subagents are allowlisted to read-only tools, and connector-reading subagents are denied shell, file-write and web tools.